Reporting code written for the legacy endpoints `/v1/organizations/cost_report` and `/v1/organizations/usage_report/messages` is the wrong starting point when the deployment runs on Claude Platform on AWS. Those endpoints form the Usage and Cost API, and organizations on Claude Platform on AWS are directed to a different one for their usage and cost figures. The API to call there is the Usage and Cost Analytics API (beta).